**Two tests before accepting a checkpoint**

Who issued a checkpoint, and for whom? Accepting one from the Access Transparency transparency log, a beta Compliance API feature, means answering both. The issuer is established when the signature verifies under a key that appears among Anthropic's published key fingerprints. The owner is established when the origin line inside the signed checkpoint matches `axt.anthropic.com/<organization UUID>`, a string built from your own organization's UUID. An API response is not an acceptable place to get that string, which rules out the `origin` field of `GET /keys`.